Reminder emails haven't worked for Kofi: several developers still skip the company login in Claude Code, so his Enterprise Admin Console settings never reach them. The console can't force the sign-in, but managed settings on each computer can.

Kofi first turns on sign-in from Claude Code. Since he removed his old managed settings, he then deploys one small file, the only one he still deploys. An administrator who kept managed settings adds these keys to them instead.

```json
{
  "forceLoginOrgUUID": "xxxxxxxx-xxxx-xxxx-xxxx-xxxxxxxxxxxx",
  "enforceAnthropicSignIn": true,
  "requiredMinimumVersion": "2.1.336"
}
```

The first key ties the computer to his organization, the second requires the sign-in for cloud provider or gateway sessions, and the third blocks earlier versions. He must not set `enforceAnthropicSignIn` or `requiredMinimumVersion` on any computer that also runs Claude Desktop on the organization's provider.